**Why an OAuth integration may need revisiting**

Code that links customers and bills their Claude organizations today may meet different endpoints, different parameters or different behavior later in the beta, and it might not be fit for production. The reason is the status of the underlying service. Linked billing rests on Claude Platform OAuth, which Anthropic offers as prerelease software under the Service Specific Terms together with the developer's own agreement, such as the Commercial Terms of Service. Anthropic's label for this is a Beta Service.